Tests-first tracking is a technique for Claude tasks that span several context windows. The developer asks Claude to create tests before it starts the work and to keep track of them in a structured format, such as a `tests.json` file. The result is a better long-term ability to iterate. A reminder in the prompt can stress how much the tests matter:

```text
It is unacceptable to remove or edit tests because this could lead to missing or buggy functionality.
```